**Diagnostic Guide: Results from `anthropic_beta_plugin_marketplace`**

The Anthropic Terraform provider's `anthropic_beta_plugin_marketplace` data source reads one plugin marketplace. The questions below match common results to their documented causes.

**Did `organization_id` produce a 400?** The argument accepts an organization's UUID or its `org_`-prefixed ID, and anything else returns a 400. Its purpose is to let a `read:org_audit` or `read:compliance_org_data` key, created for all of a parent organization's linked organizations, read a child of that parent instead of the organization where the key was created.

**Did it produce a 404?** The explanation depends on the key. With the parent-wide key just described, either the organization is not a child of the key's parent or the Plugins API is not available there. With any other key, only its own organization's ID is permitted, and another organization yields a 404.

**Can `organization_id` be omitted?** It is optional, except that a key with no organization of its own must pass it every time.

**Is `default_installation_preference` null?** A member's personal plugin marketplace returns null here. An organization marketplace instead reports the organization-wide setting for each Plugin that lacks its own: `required`, `auto_install`, `available` or `not_available`.

**Can Plugins be uploaded to this marketplace?** Check the `source` attribute. `manual` marks a marketplace whose Plugins are uploaded. `github`, `gitlab` and `public_git` mark one synchronized from the Git repository its owner connected, and these accept no uploads.

**Where is Anthropic's own catalog?** It corresponds to the `source` value `directory`, and this API does not list it.